A plugin skill, as specified in the component schemas of Anthropic's create-cowork-plugin skill (repository anthropics/knowledge-work-plugins), lives at `skills/skill-name/SKILL.md` and is Markdown with YAML frontmatter. Two frontmatter fields are required. `name` is a string identifier in lowercase with hyphens that matches the directory name, and `description` is a third-person string with trigger phrases. The `metadata` field is optional and holds a map of arbitrary key-value pairs such as `version` or `author`.

```yaml
---
name: api-design
description: >
  This skill should be used when the user asks to "design an API",
  "create API endpoints", "review API structure", or needs guidance
  on REST API best practices, endpoint naming, or request/response design.
metadata:
  version: "0.1.0"
---
```